**Am I right that listing and creating organizational groups in Zoom Workforce Management use the same URL, just with different HTTP methods?**

That's correct. The Workforce Management reference in the Zoom plugin, found in Anthropic's knowledge-work-plugins repository, lists both operations on one path:

```
GET  /workforce-management/organizational-groups
POST /workforce-management/organizational-groups
```

A GET request on that path gets multiple organizational groups, under the operation ID `getMultipleOrganizationalGroups`. A POST request on it creates an organizational group, under the operation ID `createOrganizationalGroup`. Neither path includes a group ID. These are two of the five operations under the Organizational Groups tag of the Zoom Workforce Management API, and both are called against the base URL `https://api.zoom.us/v2`.